React Spectrum (S2), a plugin in the Claude marketplace for building apps with Adobe's React Spectrum component library, works from published documentation. Its listing states that it uses the React Spectrum documentation content available at https://react-spectrum.adobe.com. The plugin's tools are for browsing that documentation, for example by listing its pages and reading them.